An empty page greets the founder of a chemistry-literature assistant who opens Anthropic's Verification Portal: no terms for her customers' traffic appear. Her product runs clients' requests on Claude models that require data retention, and she'd like to give those clients a no-retention option.

Her situation matches the purpose of offering zero data retention (ZDR) to end customers. A company offers it to eligible end customers when it runs their requests on models that require data retention. Only some companies can offer it, however.

When the portal doesn't show the terms, the company asks its Anthropic account team three things: whether it can offer ZDR, which terms apply, and how to accept them. A company with no account team asks the Anthropic sales team at https://claude.com/contact-sales. Even after a yes, ZDR goes only to eligible business customers on the models that the terms cover.